**I'm new to this area, but I gathered that Project Glasswing was meant to put Claude Mythos-level security abilities in defenders' hands before anyone else's. Have I got that right?**

Yes. Anthropic said in an October 6, 2026 article that it built Project Glasswing "to give defenders that capability first." The capability in question is examining one's own systems the way a skilled attacker would, using models with the capabilities of Claude Mythos. Project Glasswing is a limited access program, launched earlier in 2026, that Anthropic describes as giving defenders of the world's critical infrastructure a head start on securing their codebases. Comcast and Booz Allen both participated.